**Q: Zoom Meeting SDK, Linux, C++. What's the call sequence to unlock raw recording?**

There are three steps, as shown in the Zoom plugin's `meeting-sdk/linux` skill. Fetch the recording controller from the meeting service, ask it whether raw recording is allowed, and start raw recording only when the answer is `SDKERR_SUCCESS`.

```cpp
auto* record_ctrl = meeting_service->GetMeetingRecordingController();

SDKError can_record = record_ctrl->CanStartRawRecording();
if (can_record == SDKERR_SUCCESS) {
    record_ctrl->StartRawRecording();
    // NOW you can subscribe to audio/video
} else {
    // Need: host/co-host status OR recording token
}
```

When `CanStartRawRecording()` returns anything else, the bot lacks permission. It then needs to be host or co-host of the meeting, or to hold a recording token. Subscriptions to audio and video belong after the `StartRawRecording()` call.